**Q: I've used Claude with Databricks for single SQL-style lookups. Can it mix tables, documents, and our own calculations in one analysis, or do I stitch those together myself?**

Claude can combine them. With the Databricks connectors, it can bring database queries, vector searches (searches by meaning over indexed documents), and custom Unity Catalog functions into a single analysis.

Validating an investment thesis is one example. Claude might query historical financial performance from your portfolio database, search past due diligence reports for similar sector investments, and apply your proprietary IRR (internal rate of return) function to model expected returns.

The work can also be iterative. Claude can query data, analyze the initial results, and refine its searches based on the findings, so one query informs the next.